Startup log text on a self-hosted Claude Managed Agents server maps to reasons that risk detection is missing from the console:

- `risk_detection.serve stays off`: the server is set up for several tenants or to reject calls with no workspace.
- `the database has not applied`: run the migration again.
- `lacks privileges` or `could not be checked`: the servers' database role needs privileges on the new tables.